**Which address to list for a cloud session**

None: a Claude Managed Agents (beta) session running in a cloud environment has no IP address for you to add, whether you started it or a scheduled deployment did. What the agent can reach is restricted through the environment's network settings, with `networking.type` set to `limited`. Claude API keys and Claude API access tokens should never be given to the agent, and storing them in a vault is no exception. These measures remain necessary because IP allowlisting (beta) screens the requests you send and is not a means of containing an agent.